A calculator tool that adds two numbers raises three questions for the developer offering it to Claude. What schema does the tool have? How should its description be written to be effective? When should Claude call it? Answering these means specifying the schema, writing the description and controlling when the call happens, and on Claude Platform those three tasks together make up defining tools.